**Ending an async call while a wait call is still unanswered**

*So here's my situation. With async tools on the Claude Messages API, Claude called the wait tool, I stored that response, and I was sitting on it when the user cancelled. I've written the `failed` result for the job. What about the wait call?*

It needs an answer too. When the last response in `messages` contains a `tool_use` block that has no result, put its result in the same message as the `failed` result. Your held wait call, the one Claude makes when it has nothing to do until a result arrives, is such a block. The recommended reply to it is `A result arrived.`

One caveat: if that last response has a server tool call or MCP connector call without a result, separate rules for server tools apply.